The next Terraform apply undoes edits made in claude.ai or Slack to five Claude Tag settings on a managed channel or workspace: `enabled`, `instructions`, `model`, `environment_id`, and `guest_policy`. How it undoes them depends on the configuration. A setting declared in `settings` goes back to its declared value. A setting that was left out is cleared, so the channel or workspace inherits it. This applies to the beta Claude Tag API, which only Claude Enterprise organizations can use.